A release manager, Ines, asked what happens to a production deployment if the approval script hangs or is missing. She wants a broken check to stop the release. Claude Code supports this with the `onFailure` field on a command hook, a script that runs before Claude acts:

```json
{
  "hooks": {
    "PreToolUse": [
      {
        "matcher": "^mcp__.*__release$",
        "hooks": [
          { "type": "command",
            "command": "/opt/example-corp/claude-hooks/release-gate.sh",
            "args": [],
            "onFailure": "block" }
        ]
      }
    ]
  }
}
```

With `"block"`, Claude Code blocks the tool call when the script can't start, times out, or exits with an unexpected code. The field needs Claude Code 2.1.295 or later. Her team should plan for one consequence: on Windows outside WSL, a bash gate script such as `release-gate.sh` can't start, so every release there is blocked.